# Decision guide: choosing and managing Claude Code plugins (2.1.143 to 2.1.145)

Claude Code's `/plugin` command opens screens for browsing, discovering and managing plugins. Three consecutive releases added information and safeguards that bear on the following decisions.

**Should I install this plugin?** Three kinds of information are visible beforehand.

- *Contents.* As of 2.1.145, the Discover and Browse screens show a plugin's commands, agents, skills, hooks and MCP/LSP servers before installation.
- *Context cost.* Version 2.1.143 put a projected context cost in the marketplace browse pane, given as per-turn and per-invocation token estimates.
- *Recency.* The browse and discover panes have shown when a plugin was last updated since 2.1.144.

**Can I turn this plugin off?** That depends on whether another enabled plugin needs it. Under the dependency enforcement added in 2.1.143, `claude plugin disable` refuses when another enabled plugin depends on the target. The refusal comes with a disable-chain hint that can be copied and pasted.

**What happens when I turn one on?** Expect its dependencies to be switched on as well. In 2.1.143, `claude plugin enable` began to force-enable transitive dependencies, meaning the plugin's dependencies and the dependencies of those in turn.

**How do I give background sessions a plugin directory?** Pass `--plugin-dir` to `claude agents`. According to the 2.1.143 changelog, that flag, along with `--add-dir`, `--settings` and `--mcp-config`, applies to the dashboard and to background sessions dispatched from it. The flags `--permission-mode`, `--model`, `--effort` and `--dangerously-skip-permissions` are accepted too, and they set defaults for the dispatched sessions.